**Q: We already support single-file uploads to Zoom Events and are adding multipart uploads. I assume multipart needs its own OAuth scope?**

No, multipart uploads need no separate scope. According to the granular OAuth scopes reference in the partner-built Zoom plugin (in Anthropic's knowledge-work-plugins repository), all three Zoom Events file endpoints share one scope. "Initiate and complete the multipart file upload", "Upload events multipart files" and "Upload events file" are each listed with `zoom_events:write:file_upload` and its suffixed form, `zoom_events:write:file_upload:admin`. The scope that covers your single-file upload is therefore the same one listed for both multipart endpoints.